**Q: Does one sender class handle all outgoing raw data in the Zoom Video SDK for Linux? I figured audio, video and share would go through the same interface.**

No, each kind of raw data has its own sender. `IZoomVideoSDKAudioSender` sends audio raw data, `IZoomVideoSDKVideoSender` sends video raw data, and `IZoomVideoSDKShareSender` sends share raw data. Share audio has two further classes: `IZoomVideoSDKShareAudioSender` is the share audio sender, and `IZoomVideoSDKShareAudioSource` is the share audio source. All five are grouped under "Senders" in the Linux API reference of the Zoom plugin, found in the anthropics/knowledge-work-plugins GitHub repository.